**Q: Once the new values are written, I assume the TRES Finance swap repricing skill checks the result and doesn't just stop there. Correct?**

Correct. Verification is the final step in the workflow of `tres-asc845-swap-reprice-skill`, part of the TRES Finance plugin for Claude Code. After the `setManualFiatValue` mutations have run, Claude is told to re-query the subtransactions and re-aggregate them to confirm that the clearing account now nets to zero. The clearing account is the ERP account you chose to zero out, such as "Swaps Clearing Account". A zero balance there is the purpose of the skill, which applies equal-value exchange under ASC 845 (Nonmonetary Transactions) by repricing the inflow legs of swaps to match their outflow legs.